**Q: I'm building host tools on the Zoom Meeting SDK for Web in Client View. I assume `putOnHold` is the call that kicks someone out of the meeting?**

No. The call that removes a participant is `ZoomMtg.expel({ userId })`. `ZoomMtg.putOnHold`, called with `bHold: true`, is a separate host control. The zoom-meeting-sdk-web skill, from the partner-built Zoom plugin, lists the host controls for Client View (the full-page integration) like this:

```javascript
ZoomMtg.makeHost({ userId });
ZoomMtg.makeCoHost({ oderId });
ZoomMtg.expel({ userId });  // Remove participant
ZoomMtg.putOnHold({ oderId, bHold: true });
```

The skill writes the identifier as `oderId` in `makeCoHost` and `putOnHold`, and as `userId` in the other two. Exiting has its own pair of methods: `ZoomMtg.leaveMeeting({})` lets a user leave, and `ZoomMtg.endMeeting({})` ends the meeting.